Covering IAM users who don't exist yet matters when blocking long-term bearer tokens for Claude on Amazon Bedrock, because the Amazon Bedrock console creates a new IAM user for each such token (also called an API key). A policy attached to one user can't reach those later users. For a member account in AWS Organizations, one attachment blocks the tokens of all IAM users in the account, present and new. To get that scope, attach the Deny policy to the account as a service control policy (SCP).